**Credentials used by `$.model.complete` and `$.model.fork`**

`$.model.complete` and `$.model.fork`, the Claude Code mods API methods that send a mod's own requests to a model, both run with the session's credentials. The first sends a prompt by itself and the second sends the conversation plus a prompt, but they are billed the same way. Whatever the session is signed in with pays for them: the user's plan, the user's API key, or the user's cloud provider.